The `legal-hold` skill in the litigation-legal plugin of Anthropic's claude-for-legal repository does not auto-refresh a hold without review. A refresh is the periodic reaffirmation of an existing hold, scheduled by the `next_refresh` field in the matter log `_log.yaml`. Even when that date comes up, the user reviews scope changes before the refresh notice goes out.